`setPropagator(TraceContextPropagator::getInstance())` is the builder step that gives OpenTelemetry for PHP a trace context propagator. It appears in the tracing setup for the Anthropic PHP SDK because OpenTelemetry for PHP, when built in code, does not register a propagator by itself. The class is `OpenTelemetry\API\Trace\Propagation\TraceContextPropagator`, and `$tracerProvider` below is your own tracer provider.

```php
use OpenTelemetry\API\Trace\Propagation\TraceContextPropagator;
use OpenTelemetry\SDK\Sdk;

Sdk::builder()
    ->setTracerProvider($tracerProvider)
    ->setPropagator(TraceContextPropagator::getInstance())
    ->buildAndRegisterGlobal();
```